A Python workload whose identity provider's signed JWT is stored in a file can call the Claude API with that file as its starting credential. Once the client exists, the request is an ordinary `client.messages.create` call, and the reply text comes from the first content block whose `type` is `"text"`. The Anthropic Python SDK piece that points Workload Identity Federation at the file is `IdentityTokenFile`, placed inside `WorkloadIdentityCredentials`.

```python
from anthropic import Anthropic, IdentityTokenFile, WorkloadIdentityCredentials

creds = WorkloadIdentityCredentials(
    identity_token_provider=IdentityTokenFile("/var/run/secrets/anthropic.com/token"),
    federation_rule_id="fdrl_...",
    organization_id="00000000-0000-0000-0000-000000000000",
    service_account_id="svac_...",
    workspace_id="wrkspc_...",
)
client = Anthropic(credentials=creds)

message = client.messages.create(
    model="claude-opus-5-6",
    max_tokens=1024,
    messages=[{"role": "user", "content": "Name three primary colors."}],
)
text = next(block.text for block in message.content if block.type == "text")
print(text)
```